`claude-sonnet-5` requests with thinking disabled convert to Claude Sonnet 5.6 through four edits: the model ID, a larger `max_tokens`, adaptive thinking and `low` effort. The same result applies to `claude-sonnet-5-5` code that used `thinking={"type": "between_tools"}`. In the Python SDK:

```python
# Before
client.messages.create(
    model="claude-sonnet-5",
    max_tokens=4096,
    thinking={"type": "disabled"},
    output_config={"effort": "high"},
    messages=[{"role": "user", "content": "..."}],
)

# After
client.messages.create(
    model="claude-sonnet-5-6",
    max_tokens=20000,
    thinking={"type": "adaptive"},
    output_config={"effort": "low"},
    messages=[{"role": "user", "content": "..."}],
)
```